Hannah owns a small pottery studio and likes the idea of handing off her office chores. What holds her back is the picture of an email going out to a student in her name, or money leaving her account, before she has seen it.

Anthropic's Claude Duet, a proactive agent in research preview that takes work through messages, asks the user before sensitive operations. Sending messages and paying are the two examples Anthropic gives, and they are exactly the cases on Hannah's mind. Claude Duet would come to her for approval first. She also has a view of the work between those moments: the user can see what Claude Duet has done and what it is doing for them, and can steer it. If a task seemed to be heading the wrong way, she could look at its activity and redirect it.